**Will the pdf skill's structure script pick up round checkboxes? I assumed it finds every control on the form.**

It won't find all of them. In Anthropic's anthropics/skills repository, the pdf skill's FORMS.md warns that `extract_form_structure.py`, the script that pulls text labels, lines and checkboxes out of a PDF without fillable fields, may not detect every form element. It names three common gaps. Circular checkboxes are missed because only square rectangles are detected as checkboxes. Complex graphics, meaning decorative elements or non-standard form controls, can also go undetected. Faded or light-colored elements may not be extracted either.

The script is run like this:

```bash
python scripts/extract_form_structure.py <input.pdf> form_structure.json
```

Its output, form_structure.json, can therefore be incomplete for forms that have any of these elements.